**`claude auto-mode reset`**

`claude auto-mode reset` is a command that Claude Code added in version 2.1.212, released July 17, 2026. It restored the default auto-mode configuration. The command showed a confirmation prompt first, and passing `--yes` skipped that prompt.

```bash
# asks for confirmation
claude auto-mode reset

# skips the confirmation prompt
claude auto-mode reset --yes
```